A wedding-planning platform calls the Claude API today and may move to Claude Models on Google Cloud (Anthropic managed). Couples chat with an assistant built on the Messages API, while a vendor-comparison job runs in Managed Agents. The team wants to know whether the move narrows its choice of models that reuse earlier reasoning.

It doesn't. Preserved thinking, the feature that determines whether Claude can use thinking blocks sent back from previous turns, covers the same nine models on both platforms and in both APIs:

* Claude Fable 5.2 and Claude Fable 5.1
* Claude Mythos 5.2 and Claude Mythos 5.1
* Claude Opus 5.6 and Claude Opus 5.5
* Claude Sonnet 5.6 and Claude Sonnet 5.5
* Claude Haiku 5.5

It is always on for these models. The team should note the hosting label, because the Google managed offering lists preserved thinking for the Messages API only.